A travel-booking startup runs a cleanup job that tidies its trip agent's notes about each traveler. The job guards its writes against simultaneous edits, and now some of them don't take effect. The developer wonders whether to resend the same request.

This is expected with a `content_sha256` precondition in Claude Managed Agents memory stores (beta), which persist notes called memories across sessions. The update is applied only while the hash of the stored content equals the hash the caller read. After a mismatch, read the memory again and retry against what is there now. In the Python SDK, where `tidy` is the job's own function, `mem` the note and `store` its store:

```python
fresh = client.beta.memory_stores.memories.retrieve(
    mem.id, memory_store_id=store.id
)
client.beta.memory_stores.memories.update(
    memory_id=mem.id,
    memory_store_id=store.id,
    content=tidy(fresh.content),
    precondition={"type": "content_sha256", "content_sha256": fresh.content_sha256},
)
```